**Where would a kubeadm pod even get a credential that Anthropic trusts? I don't want to stand up a separate identity service just to call Claude.**

The cluster already issues one. Self-managed Kubernetes clusters, including kubeadm, k3s, OpenShift and on-premise distributions, sign an OIDC JSON Web Token (JWT) for every pod through projected service account tokens. A projected service account token is a JWT that Kubernetes writes into a volume in the pod, identifying the pod's Kubernetes service account.

Workload Identity Federation (WIF) is the Claude Platform feature that accepts this JWT, so the pod can authenticate to the Claude API with it. Your part is to project the token into the pod, register the cluster as an issuer with Anthropic, and add a federation rule that matches the token.